With `defer_loading`, a Claude API tool is excluded from the initial system prompt and gets loaded on demand, at the point when tool search returns a `tool_reference` for it. Every tool supports it apart from the wait tool, but the placement differs. For `mcp_toolset` it is handled through the MCP toolset configuration. For the computer use and browser use toolsets it is set per member inside `configs`, never on the entry, and all enabled members need the same value. A single member's setting looks like this:

```json
"configs": {
  "javascript_exec": { "enabled": true, "defer_loading": true }
}
```